Two teachers at the same school are planning a science unit. Priya asks Claude to read the lab schedule and gets a summary. Her colleague Tom asks for the same document in his own conversation, and Claude can't find it. Priya wrote the schedule, and Tom's Google account can't open it.

This follows from how the Google Drive connector for Claude works. Google builds and runs the connector, and each person who uses it signs in with their own Google account. Claude can reach only the files that the signed-in account can open. Priya's connection gives Claude her view of Drive, and Tom's connection gives Claude his.

Tom needs a Google account that can open the schedule. When his account has access to the file, it falls within what Claude can reach through his connection.